The visibility picked when creating a classic Claude project isn't permanent: its creator can open a private project to the whole organization, or close a public one, whenever needed. On a Team or Enterprise plan with public projects and project sharing enabled, open the project, click the "Share" button beside its name on the right, and click the current value under General access. Switch from "Only people invited" to "Everyone at [your organization]" to go public, or the reverse to go private.